Three things belong in a well-specified request for financial analysis from Claude: which company the work covers, what kind of analysis is wanted, and which parameters it must follow. An analyst who needs a discounted cash flow (DCF) valuation would write "Create a DCF model for Company XYZ" and add whatever parameters the model requires. Stating requirements this clearly is a recommended practice for Claude for Financial Services Skills, the set of six Skills covering work such as comps, DCF models and earnings updates. Access to this research preview is limited to Claude for Financial Services users admitted from a waitlist.